Messages API calls may fail briefly just after you select your own Amazon S3 bucket for a workspace on Claude Platform. A 503 status at that moment can simply mean that the storage change, made under the Enterprise Frontier Safeguards beta, has not yet taken effect, and it can occur after a correct setup. Waiting a minute and sending the call again is the remedy. The code that identifies this case is `storage_not_ready`.